**Sending one Claude Code telemetry signal to its own collector**

An organization may want Claude Code's metrics to go to one OpenTelemetry collector while the other signals go elsewhere. The administrator does this in managed settings, the configuration for all users, by setting the variable specific to that signal, for example `OTEL_EXPORTER_OTLP_METRICS_ENDPOINT`. If the administrator also supplies a credential for just that signal, such as `OTEL_EXPORTER_OTLP_METRICS_HEADERS`, any endpoint that a developer set for the same signal is dropped (v2.1.217 or later). Terminal sessions that get their collector from the Enterprise Admin Console ignore endpoint variables, so their destination is changed in the console.